`workflow_run_id` serves as the grouping key for threads in a Claude Managed Agents (beta) session that uses dynamic workflows. It is present in two places for a thread created by a run: on the thread object, and on the `session.thread_created` event that announces the thread. For any thread outside a run, both places hold `null`. This Python function buckets parsed thread objects by run:

```python
def group_by_run(threads):
    runs = {}
    for thread in threads:
        run_id = thread["workflow_run_id"]
        if run_id is not None:
            runs.setdefault(run_id, []).append(thread)
    return runs
```